**Architecture record: async tools for the research assistant**

*Status:* accepted. *Platform:* Claude Managed Agents, new client.

**Context.** Our assistant hands work to subagents, starts workflow runs and consults an advisor. Several of its tools are slow. Without async tools, a Managed Agents agent does nothing further until its calls return, so users who type a question mid-task get no reply for a while.

**Decision.** New sessions are created with `async_tools={"type": "enabled"}`. The agent can then carry on with other work and respond to users while calls are running.

**Reach of the setting.** One value on the session governs the primary thread, the subagents and the workflow runs' threads. Waiting calls from all of them arrive on the session stream as they come, so a single stream handler must be ready for calls from any of these threads. The advisor's thread isn't covered, and neither is the thread of an outcome evaluation if we add one.

**Approvals.** Our one approval-gated tool posts a summary to a team channel. While that call waits for a person, only that call is held, and the agent proceeds with everything else. We confirmed that nobody expects the research to halt during this review. Had the requirement been a complete stop until a person decides, we would have kept async tools off.

**Costs accepted.** The client must be written to answer calls the way async sessions require. Runtime and token spending may rise.

**Prerequisites.** The Claude SDK and the `ant` CLI go to their latest versions, because older ones lack the field. `EnvironmentWorker` serves our tool calls and gets updated before the first async session. A team using the session tool runner would need to update it likewise.